**Confirming that messages are not being processed**

To find out whether a Zoom Windows SDK app lacks a Windows message loop, put a print statement inside a callback and watch for its output. The suggested place is `onAuthenticationReturn(AuthResult ret)`, and the suggested line is:

```cpp
std::cout << "CALLBACK FIRED!" << std::endl;
```

If the text never appears, the diagnosis is that Windows messages are going unprocessed. The Zoom plugin's Windows message loop guide presents this check as its "Quick Test" for a missing loop.